The drafting reference of the grant-rfp-writer skill, in Anthropic's Small Business plugin, advises proposal writers to be specific. It contrasts two sample sentences. "We have extensive experience serving at-risk youth" scores below "Since 2019 we have served 380 students annually across four school districts, with 71% advancing two grade levels in reading within twelve months." The second carries a date, counts, and a measured outcome. The reference states the principle as "Numbers with sources beat adjectives, always."